**Summarizing automatically when a Claude API prompt gets large**

To have old turns condensed without sending a separate summary request, set an input-token trigger on the conversation's requests. The smallest value the Claude API accepts is 50,000 tokens. Expect one slow turn: the call that passes the limit has to produce the summary before its reply, and the user waits through both. This behavior is threshold compaction, a beta enabled with `compact-2026-01-12` and an edit of type `compact_20260112`. These Python keyword arguments are added to each request:

```python
extra = {
    "betas": ["compact-2026-01-12"],
    "context_management": {
        "edits": [{
            "type": "compact_20260112",
            "trigger": {"type": "input_tokens", "value": 50000},
        }]
    },
}
```